`rate_limits.spend_limit` is a status line field that Claude Code added in version 2.1.251. It came together with a Spend limit bar in the `/usage` command. Both additions are meant for a specific group: developers who are behind a Claude apps gateway with spend limits. The bar appears in `/usage`, while the field is the status line's form of the information.